A long-running service on Idira Secure Workload Access (SWA) needs more than one Claude API access token over its life, and every exchange through Workload Identity Federation takes a JWT-SVID, the short-lived identity token that SWA issues. The Anthropic SDK goes back to its token source on each of these occasions. If the application passed it a function that fetches JWT-SVIDs from the SWA Agent, called a token provider, that function is invoked once more. If spiffe-helper maintains a token file instead, the SDK opens the path in `ANTHROPIC_IDENTITY_TOKEN_FILE` and reads it again.